A user who works through the built-in browser in Claude Cowork, through Claude in Chrome, or through the cloud browser has a way to supply PINs and API keys without pasting them into the chat. Those three browsers are the ones Anthropic named on Dec 18, 2026 as supporting the feature, which is Claude's secure form for entering PINs and API keys during browser tasks.